Knowing which part of a Claude API eval is in doubt points to the checks to run. Worry about whether there is enough signal for the decision falls under "can it detect the change you're after." Suspicion about scoring leads to grader design, and concern over how cost and latency are measured leads to metrics hygiene. Questions about the scaffolding belong to harness design, while questions about the cases themselves belong to task design. Together these five groups make up the eval health checklist.